**My type checker says items from the memory listing might be a `MemoryPrefix`. Is that a bug in the types, and can I list only part of a store?**

The types are correct. ListMemories in Claude Managed Agents (beta) returns the union `Memory | MemoryPrefix`, which means some returned items may not be memory documents. Check which kind you have before treating an item as a `Memory`, the text document stored at a path.

To list part of a store, use the two filters that the endpoint takes, `path_prefix` and `depth`:

```
GET /v1/memory_stores/{memory_store_id}/memories?path_prefix=<prefix>&depth=<depth>
anthropic-beta: agent-memory-2026-07-22
```

The call also accepts `view`, set to `"basic"` or `"full"`, which controls whether `content` is populated.